# Code review: building the creation request for a Managed Agents session

A pull request added optional async tools to a service that creates sessions in Claude Managed Agents (beta, header `managed-agents-2026-04-01`). The reviewer left three comments.

**1. The "off" case sends null.** When the service's feature flag was off, the serialized request body contained this field:

```json
{"async_tools": null}
```

The API refuses a null value here and returns status 400. The reviewer asked for the key to be dropped altogether, or else set explicitly:

```json
{"async_tools": {"type": "disabled"}}
```

Either form creates the session, and the response shows `{"type": "disabled"}`.

**2. The field name differs across the team's clients.** The team also maintains Go and Java clients. The wire name `async_tools` appears as `AsyncTools` in the Go SDK and as `asyncTools` in the Java SDK. C# follows the Go spelling, and PHP follows the Java one.

**3. One failure tears down healthy sessions.** The draft treated a creation error containing `is not available for this session` as a sign that every session had lost async tools, and it rebuilt them all. The reviewer explained what that 400 error (code `async_tools_unsupported`) says: Anthropic isn't offering async tools to this caller or for this session's configuration, or it has withdrawn them. A withdrawal applies to new sessions. Sessions that already exist keep their async tools, so the rebuild was unnecessary. The revised code creates the new session with `async_tools` omitted and alerts an engineer, who can contact support.